**Default scope of the CMEK setup key policy**

Anthropic's setup key policy for an AWS KMS customer-managed encryption key (CMEK) applies across the whole Anthropic organization. As long as no workspace condition has been added to it, any workspace in that organization can use the key. Narrowing the scope takes an optional key policy condition that lists the permitted workspaces by their compartment IDs.